Marguerite inherited the publishing duties for her company's invoicing MCP server from a colleague who left. The domain already has a key published in DNS, and she has no idea which signing method her login has to use.

The answer is in the record itself. For DNS or HTTP authentication to the official MCP Registry (in preview), the domain publishes a proof record of the form `v=MCPv1; k=...; p=...`, where `k=` names the algorithm and `p=` holds the public key. The `--algorithm` flag of `mcp-publisher` must match that `k=` value.

She reads the record from the exact domain she passes to `--domain`:

```bash
dig TXT example.com +short
```

If the MCPv1 line shows `k=ecdsap384`, she sets `--algorithm` to `ecdsap384`. If it shows `k=ed25519`, the flag's default already fits. With HTTP authentication she would read `k=` from the `/.well-known/mcp-registry-auth` file instead.